Nobody at a hotel-housekeeping software company ever wrote an `inference:` block, yet the room-assignment agents on its self-hosted Claude Managed Agents server answer without trouble. A new developer wants to know where those model calls travel and what other destinations exist.

The destination is controlled by one entry in the server's settings file, `inference.provider`. Its default is `anthropic`, which sends calls to the Claude API and authenticates with `ANTHROPIC_API_KEY`, so that is what the company has been using. Four other values are accepted:

- `bedrock` for Amazon Bedrock
- `vertex` for Claude Models on Google Cloud (Google managed)
- `foundry` for Microsoft Foundry
- `gateway` for a model gateway that you run yourself

Switching means adding the chosen provider's settings, giving the server that provider's credential, restarting the servers, and checking the provider afterward.